**Scheduling Graders by Cost in a Claude App's Eval Suite**

How often an eval can run depends partly on what grades it. Take a Claude-powered tutoring app that classifies each student question by subject, explains the answer, and sometimes critiques an essay's argument.

**Subject labels: every run.** The label comes from a closed set, so exact match grades it. Programmatic checks of this kind (exact match, contains-substring, JSON schema validation, a fixed-set label, code compiling, a test passing) are deterministic and free. They fit numbers, labels, structured data and pass/fail results. They turn brittle on free-form prose with many valid phrasings, which needs a judge.

**Explanations: every pull request.** An explanation has no single correct wording but has clear quality criteria. A model-graded pointwise rubric fits: a second Claude call reads the question, one explanation and the rubric, then returns a score with a short explanation of its own. It needs no baseline and gives an absolute number per case rather than a win rate. `claude-haiku-5-5` is cheap and fast enough to judge on every pull request.

**Subtler criteria: a stronger judge.** `claude-sonnet-5-6` is the balanced middle option. `claude-opus-5-6` justifies its cost where criteria are nuanced enough that a weaker judge would miss the point. The same three choices apply to pairwise judges, which compare two outputs. Whichever is chosen, it should not be the exact model under test.

**Essay critiques: when a person is free.** If nobody can write a rubric for whether a critique reasons soundly, a person grades a small curated subset by hand. A handful of such grades may be worth more than a hundred model-graded ones, but human time caps how often this part runs.